Switching off Anthropic's human review for a new Workspace depends on an approval that Anthropic gives to the organization. An organization that lacks it and still sets `human_review` to `disabled` inside `inference_data_privacy` (a field that needs the `efs-2026-10-01` beta header value) is refused by the Claude API's beta Create Workspace call. Anthropic support is where to ask for the approval. The refusal has status 400, and `error.details.error_code` holds `approval_required`.